Marta builds a trip-planning assistant for a cycling club with the Claude Agent SDK. Her custom tool, a function of her own that Claude can call, returns rain chances and accepts a number of forecast hours. Club members rarely say how many hours they care about, so she wants 12 to apply whenever nobody specifies a value.

An optional parameter covers this, and it takes two changes. First, she declares the parameter optional in the tool's input schema, which is the declaration of the arguments the tool accepts. Claude may then omit it. Second, she applies the default inside the handler, the async function that runs when Claude calls the tool.

In TypeScript that means `.optional()` on the Zod field and `args.hours ?? 12` in the handler. In Python it means a JSON Schema that leaves `hours` out of `required`, and `args.get("hours", 12)` in the handler.